**`map_query_to_reference`: signature and return values**

`map_query_to_reference` is the complete pipeline function defined in the scArches (single-cell architecture surgery) guide of the scvi-tools skill in Anthropic's bio-research plugin. It maps query data to a pre-trained reference model. `adata_query` is an AnnData with raw counts, `reference_model_path` points to the saved model, and `model_type` is "scvi" or "scanvi". `max_epochs` sets the fine-tuning epochs, while `confidence_threshold` is the minimum prediction confidence for scANVI. It returns the mapped AnnData and the query model.

```python
def map_query_to_reference(
    adata_query,
    reference_model_path,
    model_type="scanvi",
    max_epochs=100,
    confidence_threshold=0.5
):
```